Periodic heartbeats on a connection to Claude Managed Agents are expected behavior when you are receiving events in real time. The server emits them so that a connection meant to last a long time stays alive while it carries the session's events to your client. The connection that works this way uses Server-Sent Events, abbreviated SSE, and you open it by calling `GET /v1/sessions/{id}/events/stream` with the session's ID in place of `{id}`.